**Before the first sign-in to Claude apps gateway on AWS**

One identity provider change has to come before any Claude Code developer signs in to Claude apps gateway for the first time: the OAuth client's authorized redirect URI must match the gateway's address. In the worked ECS Fargate example, where Okta is the sample provider, that address is the private hostname configured as `listen.public_url` in `gateway.yaml`. Append the callback path to it, so that the OAuth client's redirect URI takes the form `<public_url>/oauth/callback`.